A client missed a meeting last month because the note he got didn't say which room to go to, and the student handling his eviction case wants the next confirmation to be complete. The appointment confirmation template in the `client-letter` skill, from the legal-clinic plugin in Anthropic's anthropics/claude-for-legal repository, sets out the date, time, place (or phone number), the student the client will meet, and the documents to bring:

```markdown
**Date:** [date]
**Time:** [time]
**Where:** [address / room / or "by phone at [number]"]
**With:** [student name]

**Please bring:** [documents needed — from case notes or leave as prompt
for student to fill]

If you need to reschedule, call us at [clinic phone] at least 24 hours before.
```

The closing line asks the client to call the clinic at least 24 hours ahead to reschedule.